To shorten a recording, a user can tell Claude, "Remove the ums and long pauses, then cut this to 3 minutes." For clips, the request might be "Find the three best moments in this interview and make vertical clips with captions." A promo can start from "Make a 30-second promo from my footage, with music and b-roll," and translation from "Add Spanish subtitles and export the SRT file." These four sample requests come from the Claude marketplace page for the Descript plugin.